Version pinning in Claude Managed Agents (beta) ties a session to one specific version of an agent. The server produces a new version for each update that changes the agent, and choosing which version your sessions use lets you promote a change or roll it back without a deploy. In Python, the pin is the `version` key inside the `agent` argument, where `agent` and `environment` were created beforehand:

```python
session = client.beta.sessions.create(
    agent={"type": "agent", "id": agent.id, "version": agent.version},
    environment_id=environment.id,
)
```